Switching between tabs, hallucinated APIs that do not exist, and outdated generated code are three problems that one Claude marketplace listing says its tool removes. The stated method is to fetch current documentation and code examples straight into the language model's context. The tool making this claim is Context7, whose listing says it brings that material "right into your LLM's context."